A freelance developer has reserved an empty box on a chess academy's lesson page and wants a live call to appear in exactly that spot. She needs the order of steps.

Component View of the Zoom Meeting SDK embeds a meeting in a specific DOM element. The Embed Meetings guide in the Zoom plugin (in Anthropic's knowledge-work-plugins repository) sets it up in four steps: import `ZoomMtgEmbedded` from `@zoom/meetingsdk/embedded`, create a client, initialize it, and join.

```javascript
import ZoomMtgEmbedded from '@zoom/meetingsdk/embedded';

const client = ZoomMtgEmbedded.createClient();

await client.init({
  zoomAppRoot: document.getElementById('meetingSDKElement'),
  language: 'en-US',
});

await client.join({
  sdkKey: 'YOUR_SDK_KEY',
  signature: 'YOUR_SIGNATURE',
  meetingNumber: 'MEETING_NUMBER',
  userName: 'User Name',
});
```

The `zoomAppRoot` option is what places the call: it receives the DOM element that will hold the meeting, here the one with the id `meetingSDKElement`. The `language` option is set to `'en-US'`, and `client.join()` comes after initialization.